Seat availability for a regional bus operator lives in an in-house reservation system that only the operator's own server can reach. A rebooking agent delegates each disrupted route to a helper, and the helpers ask for seat counts. The developer can run the lookup but is unsure how the answer reaches the helper that asked.

This is a custom tool, meaning one whose result the client supplies, called from a subagent in a Claude Managed Agents multiagent session (beta). The request is cross-posted to the primary thread, so it shows up on the session stream. The client replies with a `user.custom_tool_result` event keyed by `custom_tool_use_id`. In the Python SDK it goes through `client.beta.sessions.events.send`, the same method used for tool confirmations. The server routes the result by that id, so `session_thread_id` is left out of the reply. With async tools, each call is answered at its own event.